Checking the user's message and controlling the agent's actions are separate problems in the Claude Agent SDK for Python. A plain function or the `UserPromptSubmit` hook handles the first, because both look at the incoming prompt. When the thing to guard is the agent's own behavior, meaning the tool calls it makes, the mechanism to use is a `PreToolUse` hook.